The Groups table for Zoom Phone, in the granular OAuth scopes reference of the partner-built Zoom plugin (anthropics/knowledge-work-plugins), covers three endpoints and two resources. `group_policy` serves both getting group policy details, with the `read` action, and updating group policy, with the `update` action. `group_setting` serves getting group phone settings, with `read`. Every scope takes an `:admin` or `:master` suffix, for example:

```
phone:read:group_policy:admin
phone:update:group_policy:admin
phone:read:group_setting:admin
```